Pasting source files into a prompt worked while a game studio's build scripts were small. Now the project on GitHub has many folders, and the developer wants the agent to see the `main` branch as files.

Claude Managed Agents can mount a GitHub repository into a session, which is one run of an existing agent. In the TypeScript SDK, the developer adds a `github_repository` entry to the `resources` array of `client.beta.sessions.create` (beta namespace):

```typescript
const session = await client.beta.sessions.create({
  agent: { type: "agent", id: agent.id, version: agent.version },
  environment_id: environment.id,
  resources: [{
    type: "github_repository",
    url: "https://github.com/owner/repo",
    mount_path: "/workspace/repo",
    authorization_token: process.env.GITHUB_TOKEN,
    checkout: { type: "branch", name: "main" },
  }],
});
```

The `url` identifies the repository, and `mount_path` says where it is mounted. The `authorization_token` is read here from the `GITHUB_TOKEN` environment variable, while `checkout` picks the branch by name.